Project tags in Claude Enterprise allow up to 16 separate tags on one project, for example `cost_center` and `client_matter`. Each tag holds a single value per project, so a project's spend can't be split across two values of the same tag. Splitting spend across tags, renaming tags or values, and setting spend limits by tag are not included in the feature.